Names like `list_meetings`, `get_meeting`, `create_meeting`, `get_user_profile`, `list_available_tools` and `get_tool_details` look like plausible Zoom tools, but they are older inferred names. None of them appeared in the probe that the Zoom plugin's tool reference (anthropics/knowledge-work-plugins, `partner-built/zoom-plugin`) relied on. The server examined in that probe was the main Zoom MCP server, for which the reference lists `get_meeting_assets`, `search_meetings`, `get_recording_resource` and `recordings_list` instead.